**Lab exercise: supervise a Claude Managed Agents session from your own machine**

*Goal.* Observe how the `auto` permission policy treats tool calls, and answer a paused call yourself. Both features used here were released on September 10, 2026.

*Background.* A permission policy in Claude Managed Agents governs whether an agent's tool calls go ahead. The `auto` policy put the decision on the server, which evaluates each agent tool call or MCP tool call and then runs it, denies it, or pauses for your approval.

*Setup.* You need an agent whose permission policy is `auto`, a running session, and the `ant` CLI. Version 1.32.0 added the command used below.

1. Attach your terminal to the session with this command:

   ```
   ant beta:sessions connect
   ```

2. Follow the session live, and send the agent a message that asks for work involving a tool.
3. When a call waits for approval, allow it. Deny the next one that waits, and watch how the session continues.
4. Connect again with the `--web` flag:

   ```
   ant beta:sessions connect --web
   ```

   The CLI serves the Claude Console's session viewer locally and opens the session there instead of in the terminal.
5. Find an `agent.tool_use` event, or an `agent.mcp_tool_use` event if the agent called an MCP tool. Read the `evaluation` field, which reports how the call was evaluated and appears alongside `evaluated_permission`.

*Check your understanding.* Which calls need you under `auto`? Only those that the server paused; it runs or denies the rest itself. Where does the `--web` viewer come from? The CLI serves it on your own machine.